Two colleagues at a logistics firm are looking for training. Hana has a prompt that turns a delivery note into a short summary in one request. It works, but nobody has scored it. Diego maintains an agent and wants to judge how well it performs and how fast it responds.

The Claude Academy course "Introduction to Evals" suits Hana and not Diego. It is meant for people who have a working prompt and no graded eval, an eval being a test on your own cases that gives you a number to decide from. Its lessons stick to prompts that run as a single call to the Messages API, which matches Hana's summarizer. Evaluating agents is outside the course, and so is measuring latency, so neither of Diego's questions is answered there.